Applying brand kit styles and fonts to an email, and drawing on brand assets that already exist, can be requested in plain language from an AI assistant connected to Attentive. Creating and editing email templates belongs to the same group of capabilities. The Claude marketplace listing calls this group Email design, one of the key features of the Attentive MCP server.